**Customizations missing for a VS Code user**

Amara teaches a programming workshop and hands students a Claude Code add-on that customizes a few parts of the interface. Students in the terminal see every change. Those on the Desktop app and those in VS Code each report different pieces missing.

The add-on is a mod (a plugin with hooks), and it draws at three render sites, the interface extension points passed as `e.component` to a `ui.render` hook. Their coverage differs. `SessionMode` and `PromptHint` render on Terminal and Desktop, which leaves out VS Code. `AgentRow` renders in the Terminal and in VS Code's Focus view, which leaves out Desktop, and it requires v2.1.326 or later of Claude Code or the extension.

Amara tells her VS Code students to update the extension and look in Focus view for the `AgentRow` drawing. The Terminal is the one app that renders all three.